A protein biochemist keeps postponing the one binding test that could sink his whole project. Each week he finds other useful work to do instead, and he has started to feel guilty about it.

The risk assessment skill in Anthropic's bio-research plugin has a name for this: the Ostrich Pattern. It asks, "Are you avoiding the scary experiment?" and calls the habit human nature but a critical failure mode. The image is an ostrich burying its head in the sand: people tend to stay in a safe local space, work laterally and put off facing existential risks.

The remedy the skill teaches is to cut straight to the critical go/no-go experiment, the most direct test of the risky assumption, even if crude. For the biochemist, that means scheduling the binding test and deciding beforehand which result means continue and which means pivot or stop.